**Q: Taking the Managed Agents MCP server quickstart to production. Is `ALLOWED_AGENT_IDS` the main access control, or should I do more?**

The TypeScript quickstart in anthropics/claude-quickstarts recommends more. For production, give the server an API key from a dedicated workspace that holds only the agents it should serve. The server's Anthropic credentials can see every agent and session in their workspace, so a workspace that contains nothing else limits what the server can reach. The workspace boundary then does the scoping, and `ALLOWED_AGENT_IDS`, the allowlist of agents that the tools will accept, becomes the second line of defense. The dedicated workspace works independently of the allowlist.